Hannah administers the servers where a publishing house runs its Claude agents. She sees new jobs appear in the queue on mornings when nobody started a fresh conversation, and she suspects a bug.

The behavior matches how self-hosted environments in the Claude API (beta) work. The queued units are called work items, and two events queue them: a session is created, or a long-dormant session receives a new message. An editor replying in a session that had been idle for a long time would produce exactly what Hannah sees. The environment worker polls for work and executes it in a self-hosted sandbox.

Each item is represented by a `BetaSelfHostedWork` object. If Hannah decides one should not continue, she can stop it with `POST /v1/environments/{environment_id}/work/{work_id}/stop`.